**Decision guide: when legal research comes back thin while drafting a brief**

This guide covers the "No silent supplement" rule in the brief-section-drafter skill, which belongs to the litigation-legal plugin of Anthropic's claude-for-legal repository.

**When the rule applies.** The draft needs an authority, and a query to the configured legal research tool (Westlaw, CourtListener, Trellis, Descrybe, or a firm platform) returns few or no results.

**What Claude is told to do.** It reports what it found and stops. Filling the gap from web search or model knowledge without asking is prohibited. The report opens: "The search returned [N] results from [tool]. Coverage appears thin for [issue / holding]." Four options follow.

| Option | What happens to the draft |
|---|---|
| 1. Broaden the search query | The search is run again with a wider query. |
| 2. Try a different research tool | Citations it retrieves carry that tool's tag. |
| 3. Search the web | Results are tagged `[web search — verify]` and should be checked against a primary source before anyone relies on them. |
| 4. Stop here | The `[CITE NEEDED]` marker, which flags a fact or rule believed true but not yet pinned to a cite, stays in place. |

**Who chooses.** The skill's reasoning is that a partner decides whether to accept lower-confidence sources, and the skill does not make that decision for them.

**How the choice stays visible.** Every citation in the draft is labelled by origin. Connector results read `[Westlaw]`, `[CourtListener]`, `[Trellis]`, `[Descrybe]`, or the name of the MCP tool. Web results read `[web search — verify]`. Citations recalled from training data read `[model knowledge — verify]`, and those handed over by the partner or senior associate read `[user provided]`.